**`cancel_queued` on the interrupt control request**

`cancel_queued` is an opt-in addition to the interrupt control request in the Claude Agent SDK for TypeScript, added in version 0.3.219. When a caller opts in, queued messages and pending-dispatch messages are cancelled alongside the abort. The capability associated with this feature is `interrupt_cancel_queued_v1`. Since it is opt-in, the cancellation applies only to interrupt requests that ask for it.